**Finding the Claude Science plugin**

The Claude Science plugin (beta) can be reached on Pro, Max, and Ultra plans at claude.ai/science or, in the Claude desktop app, under **Settings > Capabilities > Claude Science**. If it isn't showing in the desktop app or on claude.ai, reload the page. The desktop app's command for this is **View > Reload**, which you should also use after turning on Claude Science in a browser. Confirm as well that you're signed in to the account you want.